"So that I can sleep" was the benefit Rakuten's Yusuke Kaji attached to a model that recognized its own mistake before he had to flag it at 2 a.m. or 3 a.m. He credited self-reflection and self-verification, and said that checking its work far more often than any earlier model altered the calculus for agentic runs lasting days. The model he was describing, in a July 2026 Anthropic article, was Claude Fable 5.